A single Messages API request can connect Claude to several Model Context Protocol (MCP) servers through the beta MCP connector, so each tool configuration has to say which server it is for. The link is made by name. A server entry in `mcp_servers` declares `"name": "example-mcp"`, and the MCPToolset (the `mcp_toolset` object in `tools`) repeats that string:

```json
{"type": "mcp_toolset", "mcp_server_name": "example-mcp"}
```

If you rename the server, update the matching value in `mcp_server_name`.